Cache diagnostics stops at organization and workspace boundaries. The Claude Messages API feature compares a request with the earlier one whose response `id` is given as `previous_message_id`, and that earlier request must have run in the same organization and workspace. If it ran elsewhere, the response reports the type below, which is not evidence that the request changed.

```json
"diagnostics": { "cache_miss_reason": { "type": "previous_message_not_found" } }
```